**Questions about steering an outcome while it runs (Claude Managed Agents)**

An outcome gives a Claude Managed Agents session a description of the finished result plus a rubric, and a separate grader scores the agent's artifact against that rubric. Outcomes are in beta under the `managed-agents-2026-04-01` header on the Claude API, Claude Platform on AWS and Claude Models on Google Cloud (Anthropic managed).

*Where can I watch the work happen?* On the session's event stream. Messages, tool use and other `agent.*` events show the agent's progress. The `span.outcome_evaluation_*` events show how many iteration loops have run and where the grader's feedback process stands. Sessions without an outcome never emit that second family.

*Must I keep prompting the agent?* No. It iterates unattended until it succeeds or uses up its iterations. A `user.message` event is available when you want to direct the work midway.

*Can I stop an outcome I no longer want?* Send `user.interrupt`. Work on the outcome pauses, and a `span.outcome_evaluation_end` event arrives with `result` set to `interrupted`, after which you can start a new outcome. The event is emitted even when grading had not begun. If no `outcome_evaluation_start` fired first, its `outcome_evaluation_start_id` is an empty string.

*Can one session pursue two outcomes at once?* It cannot, since a session supports a single outcome at a time. Outcomes can run in sequence: wait for the terminal `span.outcome_evaluation_end` of the first, then send another `user.define_outcome` event.

*Is the session finished after the last evaluation?* It remains usable. You can carry on with it as a conversational session or define another outcome, and the history of the earlier outcome is retained either way.